A site reliability engineer at a media company is retiring an old prototype that called Claude. The project will not come back, and he wants its credential shut off permanently, with no way for someone to switch it on again later.

Revoke API Key in the Claude API's beta organization API does this. It turns an API key off for good:

```
POST /v1/organizations/api_keys/{api_key_id}/revoke
```

He replaces `{api_key_id}` with the ID of the prototype's key. Revoking can't be undone, so he checks that the ID belongs to the right key before sending the request. If he were unsure whether the key might be needed again, Disable API Key (`POST /v1/organizations/api_keys/{api_key_id}/disable`) would suit him better, since it turns a key off only until it is enabled again.